Threshold compaction, in beta on the Messages API, reaches ten fewer models on Microsoft Foundry (hosted on Azure) than on Microsoft Foundry (hosted on Anthropic): seven versus seventeen. The feature summarizes older context once a token threshold is reached. Listed only under Anthropic hosting are Claude Fable 5.2, Claude Fable 5.1, Claude Fable 5, Claude Mythos 5.2, Claude Mythos 5.1, Claude Mythos 5, Claude Opus 5.6, Claude Opus 4.7, Claude Opus 4.6 and Claude Sonnet 4.6.